**Input mechanisms of `ant`, matched to data**

Flags, stdin and `@file` references are the three mechanisms that the `ant` CLI offers for passing a Claude API request body, and each suits one shape of data:

| Mechanism | Use it for | Example |
| --- | --- | --- |
| Flags | Scalar fields, short structured values | `--max-tokens 1024` |
| Stdin document (JSON or YAML) | Nested or multiline bodies | `< body.json` |
| `@file` reference | File contents in string or binary fields | `"@./scan.pdf"` |

A stdin document can name any file you can read, so use only one whose origin you trust as much as your own command line.